**Three causes behind rejected External Storage setup requests**

Question: Our automation authenticates with an access token that works for other jobs, yet Anthropic's Admin API rejects each call to set up our own storage bucket. Is the token the problem?

Answer: It might be. The Admin API requests that set up External Storage, the customer-owned storage used with Enterprise Frontier Safeguards (EFS, in beta), return an error in three situations. The first is that your organization doesn't have access to EFS yet. The second is that the request doesn't send the beta header. The third applies only when you use an access token: the token lacks the `org:admin` scope. Since you use a token, confirm its scope, then check the header and your organization's EFS access, because any one of the three is enough to cause the error.